Where a scheduled agent runs determines what can be attached to its deployment in Claude Managed Agents (beta). A team on a self-hosted environment can give the deployment memory stores, provided an SDK worker is in use and the attachment is made by API or SDK call, since that choice is missing from the Console form. The same team must target a cloud environment if runs need files or a GitHub repository. The resource types involved are `memory_store` in the first case and `file` and `github_repository` in the second.